# Life Cycle of a Claude Code Key on Claude Platform

This passage follows one API key from creation to the end of its use. It applies to members who sign in to Claude Code with a Claude Console account.

**Creation.** Signing in is what produces the key. Claude Code mints a per-user API key inside the organization's Claude Code workspace and the member is added to that workspace. If this is the organization's first such sign-in, Anthropic creates the workspace automatically at that moment. An admin cannot prepare keys ahead of time, because manual key creation from the Console is unavailable in this workspace.

**Everyday use.** The workspace keeps Claude Code traffic apart from the organization's other API workloads, and two controls apply to it:

- *Rate limits.* Claude Code usage is rate-limited separately. Admins can cap the share of the organization's limits that it takes under Rate limits in the Claude Console (`platform.claude.com/spending/rate-limits`).
- *Spend limits.* A monthly spend limit can be set per user. No other workspace on Claude Platform supports per-user monthly spend limits.

**End of use.** The key depends on its owner's membership. Removing that person from the Claude Code workspace, or from the organization, makes the key stop working. This is a difference from a workspace key, which is not tied to an owner in that way. A script that borrowed a colleague's Claude Code key therefore fails once that colleague is removed.

**A warning about the whole workspace.** Removing a member affects that member's key. Archiving the Claude Code workspace reaches much further: it disables Claude Code sign-in through Console billing for everyone in the organization.